A cookbook publisher wants metric quantities added throughout 300 recipe files. Its editor has two worries: a failed attempt could mangle the manuscripts, and "looks right" is no way to approve so many edits.

The plan-validate-execute workflow for Agent Skills (folders of instructions and scripts that Claude uses) answers both. Claude writes the proposed edits to a structured plan file, a script checks it, and execution comes last.

Planning is reversible. Claude can iterate on the plan file as often as necessary without touching the originals, so a rejected draft leaves every recipe as it was. Planning is also machine-verifiable, because the script provides an objective check before any change is applied. Here the developer's script recomputes each conversion and confirms that every target line exists, and its error messages point to the specific entries that need fixing.